**When Zoom calls my Team Chat webhook, how am I supposed to know the request really came from Zoom?**

Use the verification mechanism that Zoom provides for Team Chat subscriptions. That is the advice on the security best practices page of the team-chat skill in the partner-built Zoom plugin, a Claude plugin for planning, building and debugging Zoom integrations, published in the anthropics/knowledge-work-plugins GitHub repository. A webhook is an endpoint of yours that receives event requests, and the page lists verifying those requests with Zoom's own mechanism as its first webhook practice. It pairs this with a second rule: treat the payload as untrusted input and validate its fields before you use them.